The header `managed-agents-2026-04-01` is a requirement for anyone who uses dynamic workflows in Claude Managed Agents. Dynamic workflows let an agent write a workflow, which is a program that runs many agents and combines what they return, and then start a workflow run, which is one execution of that program. The feature is in beta on every model, so a developer has to send this beta header whichever supported model the agent uses.